"Which release do I need if I want API version 2026-10-21?" asked a freelance C# programmer building an internal assistant for a small publishing house. His project used Anthropic.Mcp, one of the packages in the Anthropic C# SDK, and he had been guessing at version numbers.

The release he was looking for is Anthropic.Mcp 1.0.0, dated 2026-10-21, which added support for the new API version 2026-10-21. The API version and the package release share the same date.

That change was listed twice in the 1.0.0 release notes, once under features and once under breaking changes. He therefore could not treat it as a purely additive update, and he planned time to rebuild and test the assistant. He also checked his reference to the `Anthropic` package, because Anthropic.Mcp 1.0.0 began requiring `Anthropic` 13.0.0 or later.